# `retrieve` and `archive` on `client.beta.tunnels.certificates` (Anthropic Python SDK)

`client.beta.tunnels.certificates.retrieve(certificate_id, *, tunnel_id)` fetches one tunnel certificate through GET /v1/tunnels/{tunnel_id}/certificates/{certificate_id}. `client.beta.tunnels.certificates.archive(certificate_id, *, tunnel_id)` archives one through POST /v1/tunnels/{tunnel_id}/certificates/{certificate_id}/archive. Both beta methods of the Anthropic Python SDK return a `BetaTunnelCertificate`. The bare `*` in each signature makes `tunnel_id` keyword-only, so it has to be passed by name and cannot be given as a second positional argument.

```python
# client is the SDK client
certificate = client.beta.tunnels.certificates.retrieve(certificate_id, tunnel_id=tunnel_id)
archived = client.beta.tunnels.certificates.archive(certificate_id, tunnel_id=tunnel_id)
```